A backend developer's service hands the Claude for Office add-in a short-lived gateway token for each user, and she needs the add-in to come back for a fresh one before it lapses. Her service is the bootstrap endpoint, the company-hosted HTTPS handler that returns per-user JSON configuration, and the field she needs in its response is `bootstrap_expires_at`.

The value is an epoch timestamp marking when this configuration goes stale. It may be given in seconds or in milliseconds; the add-in detects which. With the field present, the add-in re-fetches the configuration before the expiry time. With the field omitted, the configuration lives until the taskpane reloads. The `/claude-for-msft-365-install:bootstrap` command in anthropics/financial-services recommends setting it when vending short-lived tokens, which is her case.